Up to three self-remediation retries, together with automated build and test, define the full autonomous way of verifying a modernized SAPUI5 or OpenUI5 app. A user who wants decision points during build and test picks half autonomous instead, and one who verifies externally picks manual, which gives a summary only. These are the three verification modes of the UI5 Modernization plugin in the claude.com marketplace.